`claude-haiku-4-5-20251001` and `claude-opus-4-5-20251101` both support structured outputs, the stable Claude Platform feature that makes a response follow a JSON schema sent with the request. They stand out among the supported model IDs because each ends in a date suffix: `20251001` on the Haiku ID and `20251101` on the Opus ID. The remaining supported IDs, such as `claude-opus-4-6` and `claude-haiku-5-5`, have no date.